Halfway through long sessions, the AI assistant that Devon built for an IT help desk starts giving weaker answers, usually after it has pulled in pages of material for an earlier step it no longer needs. Anthropic's article "Building multi-agent systems: When and how to use them" names a problem that fits: context pollution. It occurs when an agent's context accumulates information from one subtask that is irrelevant to subsequent subtasks. It matters because large language models have finite context windows, and response quality can degrade as context grows. The remedy Anthropic describes is isolation through subagents, which are separate agents that each operate in their own clean context focused on a specific task. Devon can move the bulky earlier step into a subagent so that its material stays out of the main agent's context.